The EFS terms, once accepted on Claude Platform, open Enterprise Frontier Safeguards (EFS) only to organizations that don't process protected health information (PHI). A Business Associate Agreement (BAA) with Anthropic leaves that limit in place. The BAA also affects two cloud platforms: for a company that has one, EFS is not currently available on Amazon Bedrock or on Claude Models on Google Cloud (Google managed). These limits matter to any company planning to offer EFS, in beta, to its customers.